A newly hired analyst at a freight-quoting service wants to post Anthropic's file of qualifying companies in a company-wide channel and email Anthropic the client roster for cross-checking. Neither step fits.

The file is Anthropic's eligibility list, which shows a platform which end customers (client companies) can be eligible for zero data retention (ZDR). It is confidential under the company's Agreement with Anthropic. It may be used only to check eligibility, and shared only with people inside the organization who need to see it for that work.

The comparison happens on the service's own systems, with its own tools or the matching script from its Anthropic account team. End-customer names aren't sent to Anthropic for this check. If Claude Code writes the matching code, neither the list nor the names should be pasted into it.